If a consumer can read a proposed trademark and know what the product does without using any imagination, because the mark directly states a feature, function, quality or ingredient, the problem is descriptiveness. If the word is simply the name of the category, "Soap" used for soap being the example, the problem is genericness. Both tests come from the knockout table, the list of intrinsic bars checked before any database search, in the `/clearance` skill of the ip-legal plugin in Anthropic's claude-for-legal repository.